**Before I plan our rollout, let me check something. My understanding is that the new AWS and Google Cloud providers in Claude Desktop both arrive in the same release, 19.9903.0. Correct?**

That's correct. According to Anthropic's changelog entry of December 10, 2026, both Claude Platform on AWS and Claude Models on Google Cloud (Anthropic managed) are available as inference providers starting in Claude Desktop version 19.9903.0. A second condition applies alongside the version number: the providers are for organizations that run Claude Desktop on third-party (3P), the arrangement that routes model inference through a provider the organization configures. With both conditions met, you start by setting `inferenceProvider` to `anthropicAws` for the AWS provider or to `anthropicGoogleCloud` for the Google Cloud provider.